**Per-thread event streams in Claude Managed Agents**

Session threads give each agent in a multiagent session of Claude Managed Agents (beta, header `managed-agents-2026-04-01`) an event stream of its own. Developers can list the threads, read the events on any one of them, interrupt a thread, archive a thread, and handle tool permissions across threads. A subagent's thread stays available until it is archived, which lets the agent that delegated to that subagent keep sending it follow-up messages.